**We're about to upgrade self-hosted Claude Managed Agents on Docker Compose. I assume the credential variables and mounts we added carry over automatically?**

They don't. An upgrade replaces `docker-compose.yml`, and that file is where those edits live. Two lists are affected: the `environment:` list of the `cma-server` service, which decides which variables reach the server container, and the `x-server-mounts` list, which mounts credential files into it.

Make the same additions in the new release's `docker-compose.yml`, and do it before you start the new stack. For example, if you had mounted a key file, the new file's `x-server-mounts` list needs that line again:

```yaml
- ./gcp-key.json:/etc/cma-server/gcp-key.json:ro
```

Re-add each variable name you had put in `environment:` as well.